A media group has several Anthropic organizations, one per publication. The developer of a newsroom research tool is about to click **Accept terms** and tells his manager it will affect only his workspace.

Accepting the terms for Enterprise Frontier Safeguards (EFS), in beta on Claude Models on Google Cloud (Anthropic managed), reaches further. It turns on the Compliance API, which starts recording activity, for his organization. The same happens for any other eligible organization linked to his [Verification Portal](https://portal.anthropic.com) profile. An organization linked to that profile after acceptance can get the Compliance API as well.

Acceptance has a second effect: an Organization Admin becomes able to turn off Anthropic Human Review.

Before clicking, he should find out which publications' organizations are linked to the profile and tell their owners about the change.